**Reconfiguring a long agent session cheaply**

Forty turns into a cached Claude API conversation, an agent needs new instructions, another tool or different effort. Editing the top-level request would invalidate cached content, whereas appending the change behind the cached prefix keeps it. Support for one such change does not imply support for the others. For effort, the models are Claude Haiku 5.5 (thinking on only), Claude Sonnet 5.5 and 5.6, Claude Opus 5, 5.5 and 5.6, Claude Mythos 5.1 and 5.2, and Claude Fable 5.1 and 5.2, behind the beta `mid-conversation-output-config-2026-07-01`. In all three cases the vehicle is a `{"role": "system"}` message in `messages[]`.